Desktop scheduled tasks and the `/loop` command are two Claude Code features that schedule work on the user's own machine. They are distinct from cloud scheduled tasks (formerly routines, in research preview), which run in the cloud and therefore keep working when the laptop is closed. Counting all of them, Claude Code has three scheduling options: two local and one in the cloud.